# What Goes Inside What: The Nested Shapes in an Anthropic TypeScript SDK Tracing Setup

OpenTelemetry setup for the Anthropic TypeScript SDK contains three nested structures. Learning each from the inside out makes them easier to write from memory.

**The console provider.** Start with `ConsoleSpanExporter`, wrap it in `SimpleSpanProcessor` under the key `exporter`, and list the processor under `spanProcessors`. All three classes are imported from `@opentelemetry/sdk-trace`. Once this provider is registered, each span, meaning each recorded operation, is written to the console.

```typescript
const provider = new TracerProvider({
  spanProcessors: [new SimpleSpanProcessor({ exporter: new ConsoleSpanExporter() })],
});
```

**The combined propagator.** A propagator places trace information in request headers. To use both W3C propagators, list them under `propagators` in a `CompositePropagator`. These three classes come from `@opentelemetry/core`.

```typescript
propagation.setGlobalPropagator(
  new CompositePropagator({
    propagators: [new W3CTraceContextPropagator(), new W3CBaggagePropagator()],
  }),
);
```

**The client option.** Within `openTelemetry`, the provider is assigned directly to `tracerProvider`, while `contentMode` is wrapped in a `traces` object one level lower.

```typescript
const client = new Anthropic({
  openTelemetry: { tracerProvider: provider, traces: { contentMode: "content" } },
});
```

Alongside these shapes are three global calls on `trace`, `context` and `propagation`, all imported from `@opentelemetry/api`. Each does a separate job.

| Call | Job |
| --- | --- |
| `trace.setGlobalTracerProvider` | Makes the tracer provider the registered one; run it before the first call to be traced |
| `context.setGlobalContextManager` | Allows SDK spans to sit under application spans |
| `propagation.setGlobalPropagator` | Gives the SDK its propagator for the `traceparent` and `baggage` headers |

The first row does not cover the third, since `TracerProvider` brings no propagator with it.